**Flags that differ between Claude Code versions in GitLab CI/CD**

A flag that appears in an example pipeline is not guaranteed to match every release, since the exact flags and parameters may vary with the version of the `@anthropic-ai/claude-code` package. Anyone writing a job for the beta Claude Code GitLab CI/CD integration can check rather than guess. To list the supported options, have the job itself execute the help command:

```bash
claude --help
```